The frontend-design skill in Anthropic's claude-plugins-official repository asks Claude to critique its own work while it is still building an interface. Where the environment supports it, Claude should take screenshots and review them. The skill explains the value of looking at an image with the line "a picture is worth 1000 tokens." The screenshot step is conditional on the environment; the self-critique is asked for throughout the build.